**Q: When did Anthropic launch its Claude plan for companies, and how was an organization supposed to get it?**

Anthropic announced the Claude Enterprise plan on September 10, 2024. Its stated purpose was to help organizations collaborate securely with Claude using their internal knowledge. Anthropic argued that teams with more context do better work, and that Claude makes an organization's knowledge easier to share and reuse among the people on a team. The announcement gave one route for getting started with the Enterprise plan, which was to contact Anthropic's sales team.